**TestDino connection problems: a decision guide**

This guide covers an AI agent that is not working as expected with the TestDino MCP server, the remote server through which agents reach TestDino test data.

**Are the requirements met?** The agent must be an MCP-compatible client, and the TestDino account must have workspace access with a project. Traffic goes over HTTPS to `mcp.testdino.com` as remote MCP, and users authenticate through OAuth 2.1 by signing in with their TestDino account.

**In Claude Code, was the plugin fully installed?** Installation takes two commands, in this order:

```text
/plugin marketplace add testdino-hq/TestDino-Plugins
/plugin install testdino@testdino-plugins
```

They load the TestDino skills and the remote MCP server. The tools become available after you start a new chat and sign in when prompted.

**Does authorization fail?** TestDino's advice is to sign in with the correct TestDino account.

**Does the server connect while no tools appear?** Open a new chat. Some clients attach MCP tools only at chat creation, so in those clients a conversation that was already open does not receive them.

**Is access to a project missing?** Reconnect using a token that has the correct scope.

**Is the problem still unresolved?** TestDino's documentation is at docs.testdino.com, and its guide to the remote MCP server is at docs.testdino.com/mcp/remote. Support is available by email at support@testdino.com.